Beyond encrypting data, a customer-managed key (CMEK) changes three things about the Claude Platform workspace it is attached to. First, the workspace can't switch to **Legacy ZDR**. Second, some features are turned off. Third, the attachment can turn on Access Transparency for the workspace, and there is no way to turn Access Transparency off again. A CMEK is a key held in your own key management service, and attaching it is permanent.